# Decision guide: choosing a Claude Compliance API integration

The Claude Compliance API, available to Claude Enterprise plans and Claude Platform customers, supplies Claude activity to third-party security platforms. Start from the job to be done and match it to an integration.

**Investigating how people use Claude.** Above Security brings claude.ai chats and Claude Code, Cowork and remote Cowork sessions into its AI-powered insider risk platform. The integration is read-only and privacy-preserving.

**Detecting malicious behavior.** Artemis Security ingests Compliance API data and correlates Claude activity with the rest of the environment for detection and investigation.

**Knowing what is in shared files.** BigID shows every file shared with Claude and identifies the sensitive attributes present at the moment a risky file is uploaded.

**Catching prompt injection.** Akto looks across Claude Enterprise chats, files, connectors and projects, and detects prompt injection, sensitive-data exposure and policy violations.

**Enforcing policy and reporting.** Airia supplies policy enforcement, automated compliance reporting and continuous audit trails across Claude usage.

**Ranking AI resources by risk.** Alignmt AI builds a risk-scored inventory from Compliance API activity and surfaces autonomous automations, write-capable connectors and sensitive-data exposure.

**Securing agents.** Three integrations approach this differently:

- Air combines posture management, real-time runtime protection and supply-chain governance for endpoint, cloud and SaaS agents.
- Akeyless Security grants Claude agents secretless, just-in-time access to databases, cloud services and SaaS APIs, with a full audit trail of every action.
- Bay gives real-time visibility and enforcement for Claude across endpoints, containers and browsers.

For Claude Platform, prompts and model responses are not available through the Compliance API, whichever integration is chosen.